AskUserQuestion, the tool Claude Code slash commands use to prompt a user, takes a `questions` array. As shown in Anthropic's plugin-dev command-development skill, each question object holds `question` (the full question text), `header` (a short label, max 12 characters), `multiSelect` (a boolean) and `options` (an array whose entries each have a `label` and a `description`).

```typescript
{
  questions: [
    {
      question: "Which authentication method should we use?",
      header: "Auth method",  // Short label (max 12 chars)
      multiSelect: false,     // true for multiple selection
      options: [
        {
          label: "OAuth 2.0",
          description: "Industry standard, supports multiple providers"
        },
        {
          label: "JWT",
          description: "Stateless, good for APIs"
        }
      ]
    }
  ]
}
```